Halfway through building a flat-pack furniture helper in PHP, a developer starts assembling the tool's output herself so she can add a field to it. She passes only that output back to the runner, assuming the SDK still records Claude's own turn.

It doesn't for that turn. In the PHP SDK's tool runner (beta), the helper that normally runs tools and appends messages for you, `pushMessages()` flags the state as mutated, so the runner skips its automatic append. The skip applies to the turn in which the call is made. Her call has to supply both messages: Claude's assistant message, and the user message with the `tool_result` blocks.

```php
$runner->pushMessages(
    ['role' => 'assistant', 'content' => $message->content],
    ['role' => 'user', 'content' => $toolResults],
);
```

Here `$message` is the current item of `foreach ($runner as $message)`, and `$toolResults` is the array of results she built.